**The Anthropic Economic Index and its Claude connector**

The Anthropic Economic Index measures how AI is actually being used in the economy. Its subject is observed use, and its data can be examined along three lines: occupations, tasks, and places. A question along the first line concerns which kinds of workers turn to AI. The second line concerns the kinds of work that AI is asked to do, and the third concerns where that use happens.

Anthropic released a connector that makes the index available from inside Claude. The connector is found in claude.ai, and it lets anyone ask Claude how AI is being used across occupations, tasks, and places. A person who wants to know something about AI use in the economy writes the question in a chat, and Claude uses the Anthropic Economic Index to answer it.

The connector removes two steps that otherwise stand between a reader and the data. The person asking does not have to download a dataset, and does not have to write analysis code. A question in plain language takes the place of both.

Three things are therefore worth keeping distinct. The Anthropic Economic Index is the measurement of real AI use in the economy. The connector is a route to that data through Claude. Plain-language questions are the means by which a person in claude.ai travels that route.